**Q: We've got a disabled telemetry destination in our Claude organization. I believe I can test it as is, and that the test won't alter its state or health. Am I right?**

You are right on both counts. In the Claude API, a disabled telemetry destination can be tested too, using the same call as for any other destination:

```
POST /v1/organizations/telemetry_destinations/{destination_id}/test
```

The test sends one span named `anthropic.test` and reports the destination's answer. It does not change the destination's configuration, `state` or `delivery_health`, so a disabled destination stays disabled afterward. Changing the state is the job of the update call, `POST /v1/organizations/telemetry_destinations/{destination_id}`.